If a teacher finds that a new personal Claude account can't be created with their district email address, one cause is that the district has verified its email domain, which blocks such sign-ups. Teachers in that district get access with their district single sign-on login and need no self-made account. They become members of a district-owned, district-managed Claude Enterprise organization, which is the form Claude for Teachers takes when a school or district sets it up.